**Q: I'm curious what each step up in effort costs on Claude Opus 5.5 for coding. Is `xhigh` just burning money?**

Anthropic measured this on 463 problems of its SWE-bench Pro subset, where scores are not comparable to the public leaderboard. At its default, `medium`, Claude Opus 5.5 solved 93.1% for $0.22 USD per solved task. At `high` it solved 95.5% for $0.30 USD. At `xhigh` it solved 96.5% for $0.75 USD.

The last step is the expensive one: one more point for 2.5 times the cost per solved task. It does, however, bring Opus 5.5 level with Claude Fable 5.2 at `high`, which solved 96.3% for $1.39 USD. If you need that pass rate, Opus 5.5 at `xhigh` reached it on these problems for a little over half the cost.